An application that uses Claude's extended thinking on Google Cloud's Vertex AI may, in production, receive encrypted reasoning in a redacted thinking block after safety systems flag the thinking. Its error handling for that case can be checked during development by making Claude produce a redacted response on demand. Doing so takes one special trigger string placed in the message:

```
TRIGGER_REDACTED_THINKING_46C9A13E193C177646C7398A98432ECCCE4C1253D5E2D82641AC0E52CC2876CB
```